**A `ping` landed inside an open block**

*My state machine for raw Claude API streams rejected a `ping` right after `content_block_start`. What does a normal tool-use stream look like from start to finish?*

Accept the `ping`; streams may include any number of them. A `claude-opus-5` response that calls a `get_weather` tool shows one in that exact position:

1. `message_start`
2. Text block at index 0: `content_block_start`, `ping`, several `text_delta` events, `content_block_stop`
3. `tool_use` block at index 1: `content_block_start`, several `input_json_delta` events, `content_block_stop`
4. `message_delta` with `"stop_reason":"tool_use"`
5. `message_stop`

Both delta types arrive wrapped in `content_block_delta` events. Allow for one exception: with a strict tool call, the `tool_use` block can stay open with no `content_block_stop`. Unknown event types should also be handled gracefully, since new ones may be added.